A product manager at a language-tutoring company is drafting a feature list for a Windows app: live lessons, captions, in-lesson messages, a saved copy of each class, and an occasional public broadcast. Before approving a vendor, he needs to know whether one toolkit covers all of it.

The video-sdk/windows skill in the Zoom plugin for Claude lists these key features of the Zoom Video SDK for Windows: session management (join, leave, manage), capture and injection of raw video in YUV I420 format, capture and injection of raw PCM audio, screen sharing of screens or custom content, cloud recording to Zoom cloud, live streaming to RTMP endpoints, chat, a command channel for custom command messaging, live transcription as real-time speech-to-text, and C# support with full .NET Framework integration.

His list maps to session management, live transcription, chat, cloud recording and RTMP streaming.